**Q: In the steroid receptor example from the Bio-Research plugin's problem inversion reference, the researchers eventually pin down the one true receptor, correct?**

They do not, because there was no single receptor to find. In this lecture example from the Problem Inversion Strategies reference, the original question asked what THE receptor for a steroid was, but the steroid bound multiple receptors at different affinities. The example illustrates the Answer Seeking Question strategy, which asks what question the data do answer. The new question was how a finite receptor pool senses infinite lipids. The answer was combinatorial sensing, where each pattern is a unique "chord." The reference describes that result as more interesting than the intended finding.